**Advisor tool and batch processing**

The advisor tool (type `advisor_20260301`, beta on the Claude API) is supported with batch processing. It pairs an executor model that writes the response with a higher-intelligence advisor model that the executor consults. Each batch item reports its own `usage.iterations` array. In that array, entries with `type: "advisor_message"` are billed at the advisor model's rates, and entries with `type: "message"` are billed at the executor model's rates.